Reading a Microsoft Clarity e-commerce conversion map involves associations between the areas people clicked and the outcomes that were recorded. One Claude marketplace skill interprets those maps and associations with guardrails against causal claims, separate revenue denominators and the definitions exactly as displayed. It is named clarity-conversion-map-contract and is part of the Clarity Insights Skills - Automations.app plugin.